A shared-services team keeps a pool of reusable cloud parts: bucket names, encryption keys and access roles that get passed to whichever subsidiary asks next. A set that served a fitness brand's class-description writer is about to go back into the pool.

These parts don't belong there. They were customer-owned storage for Enterprise Frontier Safeguards (EFS, in beta) on Claude Platform, and a workspace used the Amazon S3 bucket. From that point on, three things should be treated as tied to the organization: the bucket name, the KMS key, and the IAM roles.

The trigger is a workspace having used the bucket, so the team should apply the rule even to a bucket that has since been detached. In its inventory, it can mark all three resources as belonging to the fitness brand's Anthropic organization and create new ones for other subsidiaries.